**I typed "skipped" in the Status cell for a few levers and "maybe" for another. Will that do?**

Neither word is one of the status values. The Status column in the options table of a measured Claude API latency search, where many changes are weighed on an eval, takes one of four values: kept, dropped, can't tell or not tried. For your "maybe", use "can't tell" if the lever was tested without a clear outcome. The skipped levers become "not tried", and that value cannot stand alone, since each such entry must carry its reason. Examples are "not tried: not available" and "not tried: small expected gain". Diff tags follow from the status, so a "not tried" row also means the change is tagged *proposed*.